"Close your personal account" may be missing from Settings > Account in Claude for several reasons. Confirm that you've switched to your Team or Enterprise organization account, that you hold a seat in the organization (Owners need one as well), and that your personal account uses the same email address. Apple App Store subscribers look for "Move to [your organization]" instead. If a banner at the top reads "Choose what happens to your personal data," use that banner. When none of this helps, organization settings may be responsible, so ask an admin.